Suppose Claude calls two custom tools in one turn on the Claude Messages API, one fast and one that takes minutes. With ordinary results, Claude sees neither output until the slower call finishes. To free Claude during that time, so it can use other tools, report progress to the user, or handle the user's next message, the application answers the slow call right away and delivers the outcome later. That mechanism is called async tools.